**Worked Example: How Outtake's Recon Agent Handles a Cloned Login Page**

The Recon Agent is an autonomous cyber investigator that Outtake built on Claude. This walk-through follows the workflow described in Anthropic's July 22, 2026 article about the company.

**Starting point.** A cloned login page appears. In the typical attack sequence the article describes, which AI has sped up, this is the middle stage: the attacker has already weaponized public data about the organization and its people, has now built an impersonation as a lure, and would next use captured access to exploit internal systems. Taking down the page alone would leave the network behind it uninvestigated, so the Recon Agent investigates that whole network.

**Evidence.** The agent gathers evidence from the impersonation event and classifies it. It is able to read, write, and run code, and it can interact with the malicious login page directly to learn where stolen credentials actually go.

**Leads.** The evidence points to connected infrastructure. The article's example is a fake Telegram account presenting itself as "Customer Support." The agent follows such leads and maps the adversarial network in a graph.

**Report.** The final step produces three things: an explanation of the investigation process, a profile of the threat actor, and a reconstructed timeline of what the attacker did.

**Duration.** As of the article's date, half of sessions finished within the 16-minute median, while runs of an hour and beyond were routine. The record at that point was two hours of agentic work before results came back.